An engineering manager named Hana is planning an AI assistant for Zoom and has a mixed list of worries: whether tool calls suit the job, where ordinary API code should take over, and what to do about whiteboards. She wants to know whether one piece of guidance handles them together. The design-mcp-workflow skill in the partner-built Zoom plugin (anthropics/knowledge-work-plugins) covers five topics. MCP fit assessment asks whether Zoom MCP, the tool-call route for Claude, suits the task. REST API vs MCP boundaries concerns which responsibilities go to which side. The remaining three are hybrid architectures, connector expectations, and Whiteboard-specific MCP routing. Hana's worries map onto the fit assessment, the boundaries topic and the Whiteboard routing, and a design mixing tool calls with API code falls under hybrid architectures.